**Q: I believe Claude Enterprise project tags aren't available to every organization yet, for instance ones that keep their data outside the US. Is that so?**

That's right, as of Anthropic's November 6, 2026 announcement. Project tags, which group project spend by codes such as charge codes or client-matter numbers, were then in beta and already switched on for eligible organizations. Some organizations were left out at that time. Anthropic's list includes those with a HIPAA configuration, those with customer-managed keys, those with zero or minimal data retention, and those with data stored outside the US. Anthropic described these organizations as "currently left out" and prefaced the list with "including," so other exclusions may exist.